Comparing Instagram Reels hooks, pacing, format or CTA (call to action) can be set up as a bounded test that uses matched evidence and pre-agreed decision rules. Planning a comparison of that kind is the role of one of the 12 instruction-only skills in Instagram Reels Skills - Automations.app, a plugin in the Claude marketplace. That skill is reels-creative-experiment.